**For an executive dashboard across our child organizations, I want named projects, split by model, per minute. How much can the parent key deliver?**

It delivers the grouping by project and none of the three extras. On the Claude usage and cost endpoints (beta, header `analytics-usage-cost-2026-08-24`), a parent organization's key that groups by `claude_project_id` is held to the first row of the grouping limits: `time_bucket_width` is `1d` or not set, the range is at most 31 days, and no other dimension is allowed. That rules out `1h`, `1m` and `model`, although `cost_type` and `token_type` don't count as other dimensions. Every organization that's read also needs access to project tags.

For names, the parent key can't call Get Chat Project Usage or Get Project Usage. Fetch them with each child organization's Analytics API key.